**The `anthropic.messages.tool_runner` span**

`anthropic.messages.tool_runner` is the OpenTelemetry span that the Claude Python SDK emits for a run of `client.beta.messages.tool_runner()`, the helper that loops between Claude and your tools. Its kind is INTERNAL and it carries `gen_ai.operation.name=invoke_agent`. Since it covers the whole loop, its duration is the end-to-end latency of the question. The span has no usage attributes, so cost has to be found by summing its child spans. As with the rest of SDK tracing, it is in beta and its name and attributes can change between versions.